A request body over 200 MB is too large for creating a plugin in a Claude Enterprise organization, and the Plugins API answers it with `413`. A full marketplace (1,000 plugins), one synchronized from Git, or files that violate the upload requirements produce `400`. The marketplace problems are solved by picking another `manual` marketplace or by changing the repository. A `marketplace_id` foreign to the organization yields `404`, and the correct ID comes from the list marketplaces endpoint. A member's personal marketplace yields `403`. All four are responses of `POST /v1/organizations/plugins`.